Sofia is a student building a Zoom Team Chat bot that stays silent. She can't tell whether Zoom's calls reach her server or whether her bot fails to get its access token.

The Team Chat troubleshooting guide in the partner-built Zoom plugin for Claude (anthropics/knowledge-work-plugins) has a debugging tool for each question. To see incoming webhooks (Zoom's POST requests to her server), she logs the event, payload and headers:

```javascript
app.post('/webhook', (req, res) => {
  console.log('=== Webhook Received ===');
  console.log('Event:', req.body.event);
  console.log('Payload:', JSON.stringify(req.body.payload, null, 2));
  console.log('Headers:', req.headers);
  // ... handle webhook
});
```

To test token generation, she runs `test-token.js`, which prints only the token's first 20 characters:

```javascript
require('dotenv').config();
const { getChatbotToken } = require('./utils/auth');

(async () => {
  try {
    const token = await getChatbotToken();
    console.log('✅ Token generated successfully');
    console.log('Token:', token.substring(0, 20) + '...');
  } catch (error) {
    console.error('❌ Token error:', error.message);
  }
})();
```